Can a Claude model be told how much budget it has, so that it adjusts its pace accordingly? On the models that support it, the Claude API does this with a task budget, which requires a beta header. Two details need confirming before an application depends on one: exactly what is counted against the budget, and the behavior when the budget is exhausted. Anthropic gives both at `https://platform.claude.com/docs/en/build-with-claude/task-budgets.md`.